Two regional agencies that recently merged still keep their campaign files in separate company spaces of the same file service. The operations manager wonders whether an AI agent can work with stored content in either space, or whether the connection is built for only one particular setup. Both spaces are Egnyte domains.

The Egnyte listing in the Claude marketplace addresses his question. It states that the Egnyte MCP server, which offers tools that AI agents can call, "enables AI agents to securely search, retrieve, and analyze content stored in any Egnyte domain." The words "any Egnyte domain" are the listing's stated scope, so both agencies' domains fall within it. The three verbs name the work: searching for content, retrieving it, and analyzing it. The listing is at claude.com/marketplace/plugins/egnyte, where the "Add to Claude" button appears.